**MCP tunnel setup in Claude Enterprise refused our own CA, and we need a new one. I assume we revoke the current CA first, then swap?**

That depends on why setup reported `the CA that you supply is not usable`.

* If your certificate authority (CA) can't issue a server certificate for the certificate's full 90 days, use the procedure for replacing your own CA. Revoke nothing at this stage if that CA is the one in use.
* For every other reason, add the new CA to the tunnel before you supply it to setup.

On a first install, go back to **Your own CA** in the certificate setup for Helm or for Docker Compose, and repeat it with the new CA.